**`/draft-offer`**

`/draft-offer` is a slash command in Anthropic's HR Plugin, the people operations plugin for Cowork and Claude Code. It drafts an offer letter with compensation details, start date and terms.

```
/draft-offer
```

After invoking it, the user tells Claude the role, level, location and comp details. The result is a complete offer letter draft that includes terms, an equity breakdown and a benefits summary.